Some tasks call for Claude Code to check with you before every edit, and on others you simply want it to get the work done. Claude Code handles both through permission modes, settings that control how much freedom Claude has to act unasked. You move between them by pressing Shift+Tab. Most developers spend their time in plan, default or acceptEdits, which are the three most common modes but not the complete set.